Diagnosing `scan_unavailable` on a plugin version's content scan in the Claude Plugins API follows a fixed sequence. Read the version again after a few minutes, then list the plugin's versions, and act on any different result that this version shows. If another scanned version in the list does not read `scan_unavailable`, this version's scan could not run, so get a new scan. Otherwise results might still be unavailable, a state in which even `completed` scans show this reason; do not upload, and check again. The `ce-plugins-2026-09-01` beta returns the value with hyphens.